A team that moves a streaming Claude app between clouds keeps its need for refusal handling. On Microsoft Foundry, on Claude Models on Google Cloud (Google managed or Anthropic managed), on Claude Platform on AWS, on Amazon Bedrock, on Amazon Bedrock (bedrock-runtime) and on the Claude API itself, a safety classifier can stop a Messages API response in progress. The feature is named streaming refusals, and its status is stable on each of those platforms. For Managed Agents, on the Claude API and Claude Platform on AWS, the status is beta.